Security reviewer Hana is defining a Claude Code subagent, a helper with its own context window, that should inspect code without changing it. She needs to know exactly which tools it will end up with.

For a non-fork subagent (one that doesn't inherit the parent conversation), two fields of the subagent definition decide this:

- **Neither set:** it inherits every tool available to subagents.
- **`tools` only:** it gets the listed tools. With `memory` enabled, it also gets Read, Write and Edit.
- **`disallowedTools` only:** it can't use the listed tools.
- **Both set:** `disallowedTools` takes precedence, and a tool listed in both is removed.

Hana lists Read, Grep and Glob in `tools`. She leaves `memory` off, since enabling it would add Write and Edit. In every case, only tools available to subagents can be granted.